A car rental firm has spare capacity on the nodes that serve its booking site and hopes to put agent sandboxes there. Those nodes can't run gVisor or Kata, the sandboxed runtimes of self-hosted Claude Managed Agents, so the plan is to fall back to `runc`, the standard container runtime.

Two cluster conditions decide whether this works. First, the cluster has to be outside Google Kubernetes Engine (GKE), and it must satisfy the requirements for other clusters, with the sandboxed runtime as the only exception. Second, the sandboxes need nodes to themselves, with no other workloads running there. The spare-capacity idea fails the second condition, so the firm sets aside separate nodes. Under `runc`, agents' commands share the node's kernel, and a kernel flaw can give an agent control of that node and all its pods.